**Q: Give me the checklist for pricing out an improve-and-rerun loop on my Claude app's eval. No hand-waving, please.**

A: Four steps, each built on real numbers instead of guesses:

1. Sum the `usage` fields across all cases, including judge calls if a model does the grading.
2. Multiply those tokens by your provider's per-token prices. The result is the cost of one pass at one rep (one run of every case).
3. Time a real pass end-to-end to get wall-clock duration, then scale it.
4. Add a rough allowance for the analysis turns in each round, which is typically small relative to the eval itself.

The one-pass cost then feeds the total for the whole hill-climb, meaning the baseline plus every planned round.